Wedding photographers use a desktop tool whose agent writes scripts to rename and sort shoots. The "Start next job" button unlocks as soon as the agent says anything, so people click it mid-task.

Text from the agent is not a finish signal. A Claude Managed Agents (beta) session, meaning a running agent instance, streams real-time updates the whole time it works: `agent.message` events carry text and `agent.tool_use` events name a tool being used. The event that means the agent has nothing more to do is `session.status_idle`, so the button should wait for that one.

In the Python SDK, `stream` comes from `client.beta.sessions.events.stream(session.id)`, opened before the user message is sent:

```python
for event in stream:
    match event.type:
        case "agent.message":
            for block in event.content:
                if block.type == "text":
                    print(block.text, end="")
        case "agent.tool_use":
            print(f"\n[Using tool: {event.name}]")
        case "session.status_idle":
            print("\nReady for the next job.")
            break
```